A touring band's merchandise app asks `claude-opus-5-6` for its five best customers. The sales tool is described only as "Runs a query," and the developer wants Claude's script to rank the rows itself and print just the winners.

With programmatic tool calling on the Claude API (code execution tool `code_execution_20260120` or later, plus `allowed_callers: ["code_execution_20260120"]` on the tool), the result reaches the script as a string. The tool's `description` should therefore spell out the output format and schema:

```json
"description": "Execute a SQL query. Returns a JSON list of rows, each with name (string) and revenue (number)."
```

When the description says the output is JSON, Claude attempts to deserialize and process it in code:

```python
import json

rows = json.loads(await query_database({'sql': '<sql>'}))
top_customers = sorted(rows, key=lambda x: x['revenue'], reverse=True)[:5]
print(f'Top 5 customers: {top_customers}')
```

More schema detail helps Claude handle the response better.